**I avoid beta features in new services as a rule. Should I skip refusal fallbacks for Claude Fable 5.2 on that basis?**

The recommended default points the other way for this model. Newly written `claude-fable-5-2` code should opt in to server-side refusal fallbacks from the start, because a request that Claude Fable 5.2 refuses simply stops when no fallback is configured. Opting in does involve a beta, and it takes three things together: the beta messages call (`$client->beta->messages->create()` in the PHP SDK), the `fallbacks` parameter naming `claude-opus-4-8` as the fallback model, and the beta header `server-side-fallback-2026-07-01`. If you keep your rule and leave these out, refused requests will end with the `refusal` stop reason and no second model.